Creating an OAuth app and approving it are separate jobs, done by people in different Claude organizations. Take a customer's finance lead who holds the Billing role: that person can approve a vendor's app, as could an Admin there, but a colleague with neither role cannot. On the vendor's side, setting up the app in the Claude Console falls to an Admin of the vendor's own organization. This split applies to Linked billing, the beta Claude Platform OAuth feature for customer-paid Claude usage.